"Our firewall blocks that recipe site, so how did the agent quote from it?" asks a developer at a meal-kit company whose menu-planning agent runs its tools on company hardware.

This is expected behavior in a Claude Managed Agents (beta) `self_hosted` environment, the type in which tools execute on infrastructure the developer controls. The company's VPC or firewall governs the outbound traffic of the sandbox itself, such as a bash command. Two tools fall outside that boundary: `web_search` and `web_fetch` execute on Anthropic's servers, in `self_hosted` and `cloud` environments alike, so local network rules never see their requests.

Control over them lives in the agent toolset. The developer can switch either tool off, or narrow each one separately: `allowed_domains` for the sites that it may reach, `blocked_domains` for the sites that it must avoid.